According to the `/demand-received` skill in Anthropic's claude-for-legal litigation-legal plugin, settlement-communication protection "attaches from conduct and context, not merely from labeling." The relevant rule is FRE 408 in federal court and the state equivalent otherwise. The skill tells Claude to research the protections that apply in the forum, then capture two things about an inbound demand letter: the settlement label, if there is one, and a first-pass read of whether the substance is in fact a compromise discussion.